**Does `inference_geo` do anything inside a per-session model override in Managed Agents, or is only the agent's value used? I override effort often and never include it.**

It is applied, just as `effort` is, and leaving it out has an effect too. In Claude Managed Agents, a per-session `model` override replaces the agent's `model` object in full. If the agent has a geography pin, an override like this one clears that pin for the session:

```json
{"id": "claude-opus-5-6", "effort": "low"}
```

With no pin, each model request follows the workspace's default inference geo at the time it is served. To keep a pin such as `"global"` while changing effort, restate it:

```json
{"id": "claude-opus-5-6", "effort": "low", "inference_geo": "global"}
```

Decide this at session create, because the pin can't change mid-session.